**I opened my laptop and Claude Desktop said Claude Code on my SSH host "stopped before finishing." Have I lost the whole chat?**

Your conversation is kept. The message `Claude Code on <host> stopped before finishing` is what you see when a host's unattended time limit ends a turn that was still running. That limit, set by an administrator on a Linux host, stops the Claude Code engine after a period with no Claude Desktop connected.

What's lost is the turn itself, meaning Claude's work on that response, together with its shell commands and background tasks. To continue, select **Try again** or send a message. For long turns, note that the count toward the limit doesn't run while Claude Desktop stays connected.